At a public library, Hannah looks after the online catalog with one colleague. She is tired of tidying code style by hand, and she also wishes someone with a specialist's eye would review changes for speed and for readers who use assistive tools.

The Claude Code Setup plugin has a category for each need when it recommends Claude Code automations. Hooks are automatic actions, with auto-format, auto-lint and blocking sensitive files given as examples. Subagents are specialized reviewers, with security, performance and accessibility given as examples. Hannah's style chores match the Hooks category, while her wish for review matches Subagents.

Claude scans the codebase with the plugin's skill and recommends the top 1-2 automations in each category. To begin with the automatic actions, she can ask:

```
"what hooks should I use?"
```

The skill is read-only, so it recommends these automations without modifying her files.